A twenty-minute overview of Claude Code's new developments appears among the sessions of Code w/ Claude 2026. According to its description, the summary goes through what shipped in Claude Code, gives Anthropic's reasons for building it, and explains how someone can get started. The session carries the title "What's new in Claude Code."